The Resend plugin, listed in the Claude plugin marketplace, provides agent skills for working with Resend to send and receive emails. According to its listing, the skills cover five areas: email API integration, agent inbox, the CLI (command-line interface), React Email components, and deliverability best practices. Besides the skills, the plugin includes the Resend MCP server. Its tagline reads "Send and receive emails, build with React Email, follow deliverability best practices."